Calling compaction on demand, the beta Claude API feature in which a request asks Claude to summarize older turns, takes a beta header and a request parameter:

```
beta header:         compact-2026-09-04
top-level parameter: compaction
```

Compaction at a token threshold, also in beta, does not share this header, since each kind has its own. A summarizer that the developer builds uses neither a header nor a parameter, because it runs in the developer's code.